`structuredContent` and `outputSchema` each get a rule in the quality checklist of the mcp-builder skill's Node/TypeScript MCP guide for SDK v2. A tool result that contains `structuredContent` should also include the same data serialized as JSON text. `outputSchema` belongs only on tools that always return JSON. The checklist adds a requirement for failures as well: an error message should state what went wrong and how to recover from it.